A property manager has inherited responsibility for a building's electric vehicle chargers from a colleague who left. Claude is already connected to them through the Monta plugin, but nobody told him what he can ask. He needs an overview and a few sample questions to copy. The plugin includes a command for exactly this:

```
/help
```

It shows what the Monta plugin can do, grouped by area, and gives example prompts. According to the plugin's listing in the Claude marketplace, its abilities include listing sites and charge points, inspecting charges and their cost breakdowns, pulling charger and utilisation reports, investigating failed or stuck sessions, and managing teams, price groups and webhooks. `/help` is one of six commands in the plugin, alongside `/charge-point`, `/charge-points`, `/charger-report`, `/charges` and `/diagnose`.